# Glossary for platforms that serve customers through the Claude API

These terms come up when other people or companies reach Claude through something you have built and you adopt user profiles.

**End customer.** A customer of yours who uses Claude by way of your product or platform. The people who chat with the support bot in your app qualify. So do developers who buy API access from you, for example through a gateway.

**User profile.** What you create for each end customer so that Anthropic can separate that customer's Claude API traffic from two other things: your own usage, and the traffic of your remaining end customers. Because of that separation, a restriction or ban can land on a single user profile and not on your whole organization.

**Zero data retention (ZDR) eligibility.** When you offer ZDR to end customers, there are two arrangements. In one, you check which end customers are eligible. In the other, end customers apply to Anthropic for ZDR and you don't check them yourself. The second arrangement applies if Anthropic has told you so.

**Verification Portal.** Where you direct an end customer, by sending them a link, when they want to use an Anthropic program through your platform.

**Cyber Verification Program.** One example of an Anthropic program that an end customer might want to use through your platform, prompting you to send the Verification Portal link.

**Enterprise Frontier Safeguards (EFS).** Something you can offer to your end customers. It has terms, the EFS terms, and offering EFS to end customers involves accepting them.